Amara heads observability at a telehealth software company, where every service reports into one internal collector that feeds the dashboards. Developers' Claude activity is the one blank area, and her collector accepts only requests that carry a token.

The Claude apps gateway, which her developers already sign in through, forwards OTLP telemetry to an observability stack. The optional `telemetry.forward_to` key in `gateway.yaml` is a list of destinations, each with a `url` and `headers`:

```yaml
telemetry:
  forward_to:
    - url: https://otel.internal.example.com:4318
      headers:
        Authorization: Bearer ${OTEL_TOKEN}
```

`${OTEL_TOKEN}` is read from the environment at boot. Amara should plan for gaps when her collector is down: the gateway doesn't buffer, retry, or store telemetry, so it drops an export that doesn't reach a destination. It logs a warning when a destination fails, and the exporting client receives a success response either way.